A GitLab configuration is the connection that lets Claude sync an organization plugin marketplace from GitLab, a beta capability on Team and Enterprise plans. Only someone with the Owner or Primary Owner role can add one. Project visibility rules depend on the host: a marketplace project on gitlab.com has to be private or internal, while a project on a self-managed GitLab instance can have any visibility.